**Turning billions of daily messages into knowledge**

Billions of messages and files move through Slack every day, and they arrive as unstructured data. Making that material into accessible, actionable knowledge is the job that Anthropic's Slack case study describes. For this work, the case study says, Slack wanted human-like understanding and nuanced analysis of conversation, and those capabilities were its reason for selecting Claude, Anthropic's family of models.